**Q: I'm new to this and have a role to fill. Which part of the Lusha Talent Sourcing plugin for Claude handles that, and is a pasted job description the only thing it's meant for?**

The relevant part is `source-movable-talent`, one of the plugin's three skills, which are named tasks that each come with a description of when to use them. Its purpose, in the words of the Claude marketplace listing, is to "Source talent for an open position." Pasting a job description is one of several situations the listing names. The skill is also meant for when the user describes a position they are hiring for, or asks who is out there or available for a role. Describing your opening in your own words therefore fits the skill's stated use as well.